Platform teams that want to validate or transform context without editing each Model Context Protocol (MCP) server are the audience for one goal of the MCP Interceptors Working Group. Under the group's 2026-04-21 charter, such teams should be able to roll out interceptors, the proposed validator and mutator primitive, while leaving individual servers unchanged. The deliverable intended for this is a common interceptor sidecar runtime. It appears among the success criteria, but its status in that charter was Ideating, so it was a goal and not a finished tool.